**Q: If I rename `anthropic_beta_telemetry_destination` to `anthropic_telemetry_destination` in my config, Terraform just keeps my existing destination, doesn't it?**

A: A rename alone does not keep it. Without a `moved` block, Terraform plans to destroy the destination and create another.

Version 0.3.0 of the Anthropic Terraform provider (2026-12-16) added `anthropic_telemetry_destination` and its data sources. To switch and keep the destination, change the type in the block and its references, remove `betas`, and add a `moved` block from the old address to the new one. That block needs Terraform 1.8 or later. The beta type, `anthropic_beta_telemetry_destination`, stays available.